A veterinary clinic chain runs an appointment-rescheduling agent as Managed Agents sessions. When a session stalls, the developer scrolls through printed events trying to work out which step hung, and she wants a timeline before picking a permanent host.

OpenTelemetry tracing fits. OpenTelemetry is a vendor-neutral standard in which a trace records one request through a system and a span records one step of it. A Managed Agents session gets a span for each Sessions API request and an `anthropic.session.turn` span for each agent turn.

Her shortlist has three entries, because OpenTelemetry support for Managed Agents is listed on three platforms: the Claude API, Claude Platform on AWS, and Claude Models on Google Cloud (Anthropic managed). Amazon Bedrock, Amazon Bedrock (bedrock-runtime), Claude Models on Google Cloud (Google managed), and Microsoft Foundry list only the Messages API.